**Forty turns into a data-engineering session, we decided all SQL must be parameterized. Should I just update the system prompt and resend?**

That would make the Claude Messages API reprocess the whole history. The top-level `system` field comes before every message in the cached prefix, so changing it discards the cache match for all those turns. For a policy or persona change late in a long agentic session, append a mid-conversation system message, which is a `role: "system"` entry in `messages`:

```json
{
  "role": "system",
  "content": "From now on, write all SQL as parameterized queries."
}
```

The instruction applies from that position onward with system-level priority, and the earlier turns are still read from cache. The feature is stable on supported models such as `claude-opus-5-6`. On Amazon Bedrock (bedrock-runtime) it works through InvokeModel only, not Converse.